**A screenshot stored under `/memories`**

If a picture sits among Claude's memory files, code that assumes every path holds text will eventually meet a request it did not plan for. Claude 4 and later models are told, in the tool's description, that three kinds of image file can be displayed: `.png`, `.jpg` and `.jpeg`. A path such as `/memories/screenshot.jpg` can therefore show up in a `tool_use` block for your application to run. The command involved is `view`, part of the Claude API memory tool (`memory_20250818`).